`name` and `description` are optional when creating a Claude API organization webhook endpoint with `POST /v1/organizations/webhooks` (beta, header `anthropic-beta: webhooks-2026-10-07`), but both fields appear in the returned `BetaNewOrganizationWebhookEndpoint` object. `name` is a short label for the endpoint and `description` holds notes about it. Each one comes back as an empty string if the request gave no value for it.